**Why the error-result pattern sometimes cannot be used**

Returning unparseable input to Claude as an error `tool_result` works only if the client holds the finished tool call. Under `eager_input_streaming` on the Claude API, the SDK may throw first: the Python stream does so from its iterator, and either beta tool runner (Python or TypeScript) does so from its loop. Sending the request again, up to a retry cap, is then the correct move. What is missing is the `tool_use_id` that a result would have to reference.